## Troubleshooting: the shell can't find `claude` after a Claude Code install

**Symptom.** The Claude Code installer finished, but typing `claude` fails. The wording depends on the platform:

| Platform | Message |
| :- | :- |
| macOS | `zsh: command not found: claude` |
| Linux | `bash: claude: command not found` |
| Windows CMD | `'claude' is not recognized as an internal or external command` |
| PowerShell | `claude : The term 'claude' is not recognized as the name of a cmdlet` |

**Fix.** Verify your PATH, the list of directories that the shell searches for commands, and correct it. One case is different: on Windows, if the error began right after Claude Code updated, restore `claude.exe` from its backup.

**Follow-on symptom.** On macOS and Linux the `claude` launcher lives in `~/.local/bin`. While adding that directory to your PATH, you may see `zsh: permission denied: /Users/you/.zshrc` or `bash: /home/you/.bashrc: Permission denied`. Both mean that you can't write to your shell configuration file.

**Diagnosis.** List the file, substituting the one named in your error:

```bash
ls -l ~/.zshrc
```

The owner is the third field of the output, and it decides the repair.

- If another user such as `root` owns the file, take ownership. This step requires administrator rights.

  ```bash
  sudo chown $(whoami) ~/.zshrc
  ```

- If you own the file, it is read-only. Make it writable.

  ```bash
  chmod u+w ~/.zshrc
  ```

**Finish.** After either repair, run the two PATH commands for your shell again.